As an AI agent nears its token limits, old tool calls and tool results that have gone stale can be removed automatically without breaking the flow of the conversation. Anthropic's guide "Building Effective AI Agents" recommends this approach as one way to manage context in hierarchical multi-agent systems, where a supervisor agent's context can grow too complex. The technique is called context editing.